# Code review: an `mcp_servers` array for the Claude Office add-ins

An admin is adding three remote MCP servers as connectors for Claude for Excel, PowerPoint, Word, and Outlook on a third-party platform. Research uses OAuth, Internal tools takes a static key, and Public docs needs no authentication. The deployed draft had this third entry:

```json
{ "url": "https://docs.example.com/mcp", "label": "Public docs" }
```

**Finding.** The optional `discover` field controls whether users sign in with OAuth. Omitted, it becomes `true` for an entry without `headers` and `false` for an entry with them. Public docs has no `headers`, so the add-in offers a sign-in that this server cannot complete. It needs an explicit `false`:

```json
[
  { "url": "https://mcp.example.com/mcp", "label": "Research" },
  {
    "url": "https://tools.example.com/mcp",
    "label": "Internal tools",
    "headers": { "X-Api-Key": "sk-tools-xxxxx" }
  },
  { "url": "https://docs.example.com/mcp", "label": "Public docs", "discover": false }
]
```

**The other entries are correct.** Research defaults to `true`, which suits OAuth. Internal tools defaults to `false` because it has `headers`.

**What to expect.** The two `false` servers connect the moment the add-in loads, sending only their configured `headers`, and show no "Connect" button. A failed attempt appears in the "Connectors" menu as "Connection failed" with a retry button.

**Rollout note.** An add-in that is already open may keep the old "Connect" button until it reloads. Ask users to restart the Office app, or to reload the page in Office on the web.